**An unfamiliar status code in a wedding-speech helper**

A site that drafts wedding toasts handles errors from the Claude API with a short list of codes the developer knew by heart. On a busy Saturday, status 529 appears. The code has no branch for it, marks the order as permanently failed and refunds the customer.

That refund came too early. The Claude API sends HTTP 529, with the error type `overloaded_error`, when demand on the API is high or the service has reached its capacity. The word "overloaded" describes the API, and the condition is temporary, so the request can be sent again.

The handler should file 529 under retryable errors and resend with exponential backoff, which means waiting longer after each failed attempt. Code that uses an Anthropic SDK gets part of this already, since the SDKs retry 5xx responses automatically, with `max_retries=2` as the default.